**Filling an approval record**

An approval record is your application's note that a person allowed a risky step. When a custom tool takes that step in a Claude Managed Agents (beta) session with async tools, where the agent calls tools from scripts, fill the record from the approver. Nothing that the agent sends should go into it. Your code that performs the step can then check the record, which matters because the agent continues working while a request for approval waits.